The **Environment** field on a Claude Tag channel rule selects the self-hosted environment for new sessions in Slack channels that match the rule's name pattern. An Owner reaches it at `claude.ai/admin-settings/claude-tag` by going to **Claude's access**, opening the **Channels** tab, and opening the rule's page, where a choice is saved the moment it is picked. The field also appears in the **Add a channel rule…** dialog used to create a rule. Setting it to **Inherit** on the rule's page ends the rule's use of that environment.